On a server-maintenance dashboard, an engineer sees an action that the agent wants to take, with Approve and Reject buttons beside it. The developer needs to pass that click back to the paused agent.

In Claude Managed Agents (beta), the reply is a `user.tool_confirmation` event. Put the ID of the tool call's event in `tool_use_id`, and set `result` to `"allow"` or `"deny"`. In Python, where `event` is the tool call event:

```python
client.beta.sessions.events.send(
    session.id,
    events=[
        {
            "type": "user.tool_confirmation",
            "tool_use_id": event.id,
            "result": "allow" if approved else "deny",
        },
    ],
)
```

Field names vary by SDK. The ID parameter is `toolUseId` in Java, `toolUseID` in PHP, and `ToolUseID` in C# and Go. C# and Go also capitalize the decision field as `Result`. Approve maps to `"allow"` and Reject maps to `"deny"`.